"How do we know it was the deploy?" asks Tomasz, a database engineer at a shipping company. He has watched confident guesses send an outage response the wrong way, and he wants to check any claimed cause before agreeing to a fix.

Two rules in the claude-tag-oncall plugin, which gives @Claude Tag oncall skills in Slack, address his concern. First, every finding that Claude posts includes the query or link someone can run to check it, so Tomasz can repeat the lookup himself. Second, the plugin tells Claude to verify state itself before calling anything a cause or a fix. That means looking at the deploy system, the flag service or the live metric. A deploy is to be named as the cause only after that check has been made.